# How to Draft an AI Diligence Statement with Claude

An AI diligence statement discloses AI's role in your work and records that you take responsibility for the result. Claude can help you write one, and so can any other AI tool. Plan on about 10 minutes, and have the specifics of your project and your review process ready, because the drafting works best with them.

**Step 1: Describe the project and what AI did.** List the exact tasks. The more detail you supply, the more precise and useful the statement becomes. A good prompt covers the tasks you gave the AI, the material you provided, how you reviewed the output against the originals, and what you corrected or added. End by asking for something concise but specific.

**Step 2: Review and refine the first draft.** Check that it describes your process accurately. The usual refinements are:

- adjusting scope so that every task you described is captured
- adding detail about your verification steps
- matching the norms and expectations of your field

A follow-up might read:

```
This is close, but add that our VP of Clinical Development also reviewed
the trial data summaries before I finalized the report. Also note that my
corrections were about trial phase classifications, not the underlying data.
```

**Step 3: Adapt it for the audience.** Readers differ in how much detail they need, so ask the AI to adjust the length. A statement in an internal strategy document might be brief, whereas one that accompanies a regulatory submission should be thorough.

**Step 4: Verify the statement itself.** It is a claim about your process, so confirm that everything in it actually happened.